**Auto mode refuses actions when its safety check isn't available. I have a UI where the user approves things. Can those actions be routed to the user instead?**

Yes, with the `askWhenAutoModeCannotCheck` option, added in Claude Agent SDK for TypeScript 0.3.339. Where auto mode's safety check isn't available, the option sends actions to `canUseTool` instead of refusing them.

It comes with a condition: set it only if a person answers. Your approval UI qualifies as long as `canUseTool` shows the action to the user and returns that user's decision. If your `canUseTool` callback answers on its own, with nobody involved, leave `askWhenAutoModeCannotCheck` unset.